Approval, or accepting terms, may stand between an organization and its first Claude Opus 5.6 request, and some organizations can't use the model under their zero data retention (ZDR) arrangement at all. These cautions apply to ZDR arrangements other than Enterprise Frontier Safeguards ZDR, a group known as Legacy ZDR, so eligibility should be confirmed before traffic moves to `claude-opus-5-6`. Enterprise Frontier Safeguards ZDR permits the model, and organizations on standard data retention have nothing to alter for the 30-day requirement.